**Troubleshooting: suspicious zeros and flat columns in Claude eval results**

*Applies to* any eval of a Claude application in which a runner script executes the app on each input and writes a row of metrics per case.

**Symptoms**

- `cost_usd` shows `$0.00`.
- `latency_s` shows `0.0`.
- `usage`, the token record for the call, is empty.
- One metric holds the same constant value on every case.

**Diagnosis**

These values are almost never real measurements. When a column that should never be zero contains a zero, treat it as a defect in the runner rather than as a finding about the app. Three causes account for the usual cases:

- The runner reads a field under a name that does not match the data.
- A lookup fails silently and yields nothing.
- A default value was substituted when an exception occurred, hiding the error.

**Fix**

Change the runner so that it fails loud. If a case completes successfully and a required field is absent, the runner raises an error and the row is never written.

**Before reporting again**

Hold back the affected numbers, whether they were headed for a chat message or a report. Go through the output and confirm that each row carries each metric, and that every value is plausible.

Any cost estimate built on the faulty rows has to be redone as well. Run a fresh pilot, meaning a small measured run, read `usage` from it, and multiply up to the full set. Do not fill the gap with historical logs or with a token guess, since guesses commonly miss by 3-10×.